**So nothing from my mailbox or OneDrive sticks around after Claude answers, right?**

Not quite. The Microsoft 365 connector for Claude retrieves documents and other content only during active queries, and each request creates a fresh data flow that's cleaned up once the response is returned. Two things outlast that cleanup. Tool call results from the connector that form part of a stored chat are retained. And if Claude saved a copy of a file, the cleanup doesn't remove it. Saving copies applies to some files and email attachments on work or school accounts; it's rolling out gradually and isn't available to every organization.